Two Slack messages can ask for nothing separately and still add up to obvious work: one engineer posts a theory about a bug, and another posts the evidence for it. A classifier that read one message at a time took no action on either. Claude, seeing both, starts a thread where the investigation is already underway and brings the two engineers into it without being @-mentioned, staying inside the permissions, tools and scope configured for it. Anthropic used this example for the August 13, 2026 update to Claude Tag.